An optics manufacturer has a Claude agent that works through hard physics questions from its design engineers. A manager has pencilled in a near-halving of wait times once the agent is told that time matters and sees the elapsed time on every request.

That estimate comes from the wrong benchmark. The 47% time saving was for a single Claude Opus 5.5 agent at `medium` effort on the median DRACO research task. In Anthropic's other tests the two changes saved less: the typical task took 14% less time on HLE and 7% less on an internal physics set, where the score also fell 3.0 points.

Lowering the effort level to `low` is the stronger lever. It saved more time and cost than the two changes did, and it lost more score. The team should score both options on its engineers' real questions.